The Batch API gives a 50% discount off a Claude model's base price, on input and output alike. For Claude Opus 5 (`claude-opus-5`), a legacy model, base pricing is $5 per million tokens (MTok) of input and $25 / MTok of output. Halving both numbers yields $2.50 / MTok for input and $12.50 / MTok for output when the requests are sent as batch requests.